**`/reload-plugins` after a mid-session update of a copied Claude Code plugin**

`/reload-plugins` moves most of a copied plugin's components to the new version's path after an update during a running Claude Code session. A copied plugin runs from a cached copy, and the version names its cache directory. Until you reload, its hook commands, monitors, MCP servers, and LSP servers keep using the previous version's path. The reload switches hooks, MCP servers, and LSP servers. It doesn't switch monitors, which require a session restart.